A data analyst at a textile mill wants to know why the looms stop. When she opens the records, a large share of stoppages carry the same catch-all label, picked by operators in a hurry. She is unsure whether any breakdown by cause means anything.

The bad actor mode of the breakdown-diagnosis skill in the Claude for Manufacturing plugin ranks assets by downtime and shows each one's most common reason code with the share of events it accounts for. It treats reason code coverage as a finding of its own. Where stoppages are heavily coded "Other," the ranking by reason is not trustworthy, and the report says so. The skill also holds that the gap is itself worth fixing, so the analyst receives the poor coding as a problem to act on alongside the ranking.